The recipe assistant in a meal-planning app keeps suggesting peanut dishes to a customer who dislikes them. A support engineer wants to see what the agent has saved about that customer and how the saved notes changed over time, without being able to alter anything.

On Claude Models on Google Cloud (Anthropic managed), one Google Cloud IAM permission covers that investigation. `memoryStores.get` authorizes reading a memory store, the memories inside it, and its version history:

```
GET /v1/memory_stores/{memory_store_id}
GET /v1/memory_stores/{memory_store_id}/memories
GET /v1/memory_stores/{memory_store_id}/memories/{memory_id}
GET /v1/memory_stores/{memory_store_id}/memory_versions
GET /v1/memory_stores/{memory_store_id}/memory_versions/{memory_version_id}
```

All three predefined roles (Admin, User and Viewer) include it. Granting the engineer `roles/claude.viewer` on the project is therefore sufficient, since that role consists of the read-only `get` and `list` permissions on workspace resources. Anyone else who holds the Viewer role can read memories and memory versions too.